**What happens to a computer use run if my driver returns an oversized image? And does anything change once lots of screenshots pile up?**

The Claude API rejects an image that exceeds the model's limits, and that rejection ends the run. The beta computer toolset in the Anthropic Python and TypeScript SDKs won't prevent this, because the SDK never reads or resizes an image. Your `BetaAbstractComputerToolset20260801` subclass has to scale every `screenshot` image and every `zoom` image before returning it.

Volume matters as well. During a long run, a single request can contain more than 20 images, and the API then applies a stricter limit to each one. Account for that stricter limit when you size images and manage screenshot history for long tasks.